`client.Beta.Vaults.Credentials.New`, a beta method of the Anthropic Go SDK, creates a credential in a vault by sending POST /v1/vaults/{vault_id}/credentials, and it returns `*anthropic.BetaManagedAgentsCredential`. Its companion `client.Beta.Vaults.Credentials.List` sends GET to that same path and returns `*pagination.PageCursor[anthropic.BetaManagedAgentsCredential]`, a page of credentials. Both methods accept a context, the vault's ID as a string, and their own params struct.

```go
client.Beta.Vaults.Credentials.New(ctx context.Context, vaultID string, params anthropic.BetaVaultCredentialNewParams) (*anthropic.BetaManagedAgentsCredential, error)

client.Beta.Vaults.Credentials.List(ctx context.Context, vaultID string, params anthropic.BetaVaultCredentialListParams) (*pagination.PageCursor[anthropic.BetaManagedAgentsCredential], error)
```